`thinking.block_binding` carries a model-specific restriction in the Claude API. This beta object (header `thinking-binding-controls-2026-08-01`) holds `prefix_mismatch_behavior`, which decides how thinking that fails the preserved-thinking prefix check is handled. On Claude Sonnet 5.5 and Claude Haiku 5.5 it works only alongside adaptive thinking:

```python
THINKING = {
    "type": "adaptive",
    "block_binding": {"prefix_mismatch_behavior": "drop_block"},
}
```

If either model runs with a different thinking setting and turns are kept after compaction (beta, header `compact-2026-09-04`), two options remain. Satisfy every condition for kept thinking, or delete the `thinking` and `redacted_thinking` blocks from those kept turns.